Some phone interactions need follow-up or escalation after they begin in Zoom Phone. One pattern sends them into Zoom Contact Center follow-up or escalation workflows and relies on shared CRM (customer relationship management) context to do so. The Zoom Phone skill of the partner-built Zoom plugin for Claude, in Anthropic's `knowledge-work-plugins` GitHub repository, names that pattern the Blended Phone + Contact Center Journey.